**Scope selection for MCP clients**

Scope selection in Model Context Protocol (MCP) authorization, version 2026-07-28, follows a fallback order for HTTP-based transports. The MCP client should request the scopes named in the `WWW-Authenticate` challenge on the server's 401 response. If the challenge names none, the client should request everything in `scopes_supported` in the server's Protected Resource Metadata (PRM) document. If `scopes_supported` is missing too, the client leaves out the `scope` parameter.